## Glossary: memory store terms for self-hosted Claude Managed Agents

These terms apply when a session on a `self_hosted` environment attaches memory stores and is served by `EnvironmentWorker`, the worker in the Python, TypeScript and Go SDKs. Other SDKs and the `ant` CLI worker don't mount stores, and neither Claude Platform on AWS nor Claude Models on Google Cloud (Anthropic managed) offers them for self-hosted sessions.

**Authoritative store.** The copy held by Anthropic. Files in your sandbox are a working copy. Memory versions, redaction, and Console viewing and editing operate on Anthropic's copy and behave as they do for cloud sessions.

**Marker file.** A file called `.anthropic-memory-store` inside each store directory. If it is deleted or its contents change, the worker won't sync that directory, so nothing should touch it.

**Mount path.** The directory where a store appears, computed from the store's name beneath `/mnt/memory/`. "User Preferences" becomes `/mnt/memory/user-preferences/`. It isn't a setting, it equals the cloud path, and the agent is told about it in the session's system prompt.

**Sync interval.** The minimum spacing between reconciliations, 15 s by default. A reconciliation happens after tool calls: remote changes are written locally and agent-modified files are uploaded. Visibility between two running self-hosted sessions therefore needs a sync on each side, usually well under a minute, compared with near-immediate visibility between cloud sessions.

**Work secret.** The per-session credential on a work item. Inside a per-session container, `handle_item()` reads it from `ANTHROPIC_WORK_SECRET` and reads the session, work and environment IDs from the forwarded `ANTHROPIC_*` variables, so the call takes no arguments. Code that prefers to be explicit passes `work_secret=` in Python, `workSecret` in TypeScript or `WorkSecret` in Go.